# Singular and plural: a lesson on Claude Tag data source names in Terraform

The Anthropic Terraform provider's eight Claude Tag data sources (Claude Tag API beta, for Claude Enterprise organizations) are easiest to remember as four nouns, each with a singular and a plural form. Every name starts with `anthropic_beta_claude_tag_`.

| Singular, reads one item | Plural | What the plural returns |
| --- | --- | --- |
| `anthropic_beta_claude_tag_slack_channel` | `anthropic_beta_claude_tag_slack_channels` | Channels set up in a workspace |
| `anthropic_beta_claude_tag_slack_workspace` | `anthropic_beta_claude_tag_slack_workspaces` | Your workspaces that are set up |
| `anthropic_beta_claude_tag_bundle` | `anthropic_beta_claude_tag_bundles` | The organization's Bundles |
| `anthropic_beta_claude_tag_bundle_target` | `anthropic_beta_claude_tag_bundle_targets` | A Bundle's targets |

Three of the singular names are also resource names: the channel, the workspace and the Bundle target, which attaches a Bundle to a channel or workspace. The Bundle itself is the exception. Terraform can read Bundles and attach them, but no resource creates one, just as no resource connects a Slack workspace. Both tasks can be done in claude.ai.

The singular channel and workspace data sources have two arguments worth learning. The first, `find_one_by`, translates Slack's own IDs into Claude Tag IDs, which begin with `slch_` for a channel and `slws_` for a workspace. It is especially useful for workspaces, since the workspace resource is identified by its `slws_` ID in `id`, while the channel resource accepts Slack's workspace and channel IDs directly in `slack`.

The second, `include_inherited = true`, changes which settings come back. Rather than the values stored on that channel or workspace, the data source reports those that apply once inheritance has been taken into account.